**Q: I'm writing acceptance criteria for our Sign in with Claude ticket. What should the tester verify?**

Have the tester sign in as one of the OAuth app's test users, since a new app in testing admits nobody else. Then two observations make up the check:

- **On the approval page:** The page where Claude asks the person to approve the sign-in should display your app's name, the value set as **App name** in the Claude Console.
- **In the token response:** The response should hold an `id_token`.

The app's creator is already a test user, and you can add more under **Test users** on the **Settings** tab. Sign in with Claude is in beta, so its endpoints, parameters, and behavior can change.